**Q: Odd one. In our Slack Connect channel the bundle is attached directly, as required, yet our Claude Tag routine couldn't get a token for the federated connection. Why?**

Routines have an extra restriction. In a Slack Connect channel (one shared with another company), or in a channel with a guest when **How should Claude work in channels with guests** is set to **Channel only**, a routine can be refused the identity token that a federated connection needs. That can happen even when the connection's bundle is attached directly to the channel.

The fix is to move the routine. Set it up in a channel that has no guests and isn't shared, and attach the bundle directly to that channel.